Why does a long-running agent end up with the same note saved twice, or with two memories that disagree? Agents in Claude Managed Agents write to their memory stores a little at a time, in the middle of their work, so duplicates, contradictions and outdated entries pile up across many sessions. The remedy on the Claude API is to have Claude review those past sessions and curate the memory. That capability is called Dreams, and it is currently available as a research preview.